**Q: Before I run `setup.sh` in the Sentry triage quickstart for Claude Managed Agents, what does it actually create?**

Run it after `uv sync`:

```bash
uv sync
./agents/setup.sh --org <organization-slug> --project <project-slug>
```

The script writes `sentry-config.json`, then uses `ant apply` to create the agent, the environment, and the vault (which will hold the Sentry credential) and to write `claude-lock.json`. Next, `oauth_setup.py` opens the browser for a Sentry consent that you complete yourself.

Read the `credential: validation status` line afterwards. A status of `invalid` signals the SSO/custom-scheme limitation: the organization rejects the user-bound OAuth token, and the org-issued token it would accept uses a scheme the vault cannot send.